**Is there a way to choose when Claude Code auto-compacts? I figured I'd set a percentage like 80.**

You can choose the point, but it's a token count, not a percentage. The `autoCompactWindow` setting determines how full the context window gets before Claude Code compacts automatically:

```json
{
  "autoCompactWindow": 500000
}
```

The number must be at least `100000`, so a value such as 80 is below the minimum. At the top end, Claude Code caps the value at your model's context window. The key works in any settings file: user, project, local or managed. If you leave it unset, which is the default, Claude Code selects a window tuned for the model you're using.